**Q: Loading Zoom's web Meeting SDK from the CDN, and the console says `ZoomMtg is not defined`. I suspect my script tags are in the wrong order. Does the order really matter?**

It does, and your suspicion is correct. The Zoom plugin's troubleshooting guide, part of Anthropic's knowledge-work-plugins repository, attributes this symptom to scripts loading out of order. Five vendor libraries come first and the Zoom meeting script comes last, in exactly this sequence, with `{VERSION}` replaced by your SDK version:

```html
<!-- Load in this exact order -->
<script src="https://source.zoom.us/{VERSION}/lib/vendor/react.min.js"></script>
<script src="https://source.zoom.us/{VERSION}/lib/vendor/react-dom.min.js"></script>
<script src="https://source.zoom.us/{VERSION}/lib/vendor/redux.min.js"></script>
<script src="https://source.zoom.us/{VERSION}/lib/vendor/redux-thunk.min.js"></script>
<script src="https://source.zoom.us/{VERSION}/lib/vendor/lodash.min.js"></script>
<script src="https://source.zoom.us/zoom-meeting-{VERSION}.min.js"></script>
```